**Quickest way to rerun just one plugin eval case in Claude Code? Six runs per tweak is slow.**

Run a single arm once. By default `claude plugin eval` runs each case three times with your plugin and three times without it (the two "arms"). This command limits it to one case, one run and one arm:

```bash
claude plugin eval . --case <case-name> --runs 1 --ablation none
```

Put one of the directory names under `evals/` in place of `<case-name>`.

Treat the result as a rough reading. One run is noisy, so confirm any change at the default three runs before you trust it. The `claude plugin eval` command requires Claude Code v2.1.269 or later.